**"Our test request got a 400, so are we done?"**

A team whose app rewrites old messages checks how Claude Haiku 5.5 treats one request with outdated thinking blocks and sees it rejected. Writing only an error handler would be incomplete. Checking which case a request gets is possible, but the Claude API can also let such thinking through to this model with no error, and the app should monitor for that as well. Both behaviors need handling whenever history isn't append-only (changed only by adding messages at the end) and the beta setting `prefix_mismatch_behavior` is left unset.